**`client.getMediaStream()` timing**

`client.getMediaStream()` returns the media stream of a Zoom Video SDK for Web client and must be called only after `client.join()` completes. The video-sdk skill of the partner-built Zoom plugin, in Anthropic's knowledge-work-plugins repository, labels calling it earlier "THE #1 MISTAKE", because the stream will then be undefined.

```javascript
// WRONG - stream will be undefined!
const stream = client.getMediaStream();
await client.join(...);

// CORRECT - get stream after join
await client.join(...);
const stream = client.getMediaStream();
```